**I'm reviewing a pull request with the line below and can't tell what each argument is for. Could someone walk me through it? It uses the Anthropic Go SDK.**

```go
err := client.Post(context.Background(), "/unspecified", params, &result)
```

That line calls an endpoint that has no typed method. Its four arguments, in order, are a context, the endpoint path, the request parameters and a pointer to the variable that receives the result. The only return value is an error, so confirm the author follows up with `if err != nil`.

When you check `params`, four kinds of value are valid: an `io.Reader`, a `[]byte`, anything `encoding/json` can serialize (`map[string]any`, for example), or one of the "...Params" structs that the library defines.